**Guarding a C# MCP server against DNS rebinding**

Protection from DNS rebinding comes from rejecting browser requests sent by other origins. The Model Context Protocol (MCP) transport specification makes that `Origin` check a requirement, and a server built on the MCP C# SDK has to implement it, because the SDK doesn't. For a local server, set `builder.Configuration["AllowedHosts"]` to `localhost;127.0.0.1;[::1]`, put accepted origins in `allowedOrigins`, and answer `403` on the endpoint path `mcpPath` for any other non-empty origin through `app.Use` middleware:

```csharp
app.Use(async (context, next) =>
{
    var origin = context.Request.Headers.Origin.ToString();
    if (origin.Length > 0 && context.Request.Path.StartsWithSegments(mcpPath)
        && !allowedOrigins.Contains(origin))
    {
        context.Response.StatusCode = StatusCodes.Status403Forbidden;
        return;
    }
    await next();
});
```